A person who is new to Claude and wants guidance on everyday conversations, on projects, or on working with files can find help articles gathered in one place. Those three areas define the scope of the Claude Help Center collection named simply "Claude", located at https://support.claude.com/en/collections/4078531-claude. Within it, a group of 8 articles carries the title Get started with Claude.